**How to finish the AI Fluency course by talking it over with Claude**

The closing exercise of the Claude Academy course "AI Fluency: Framework and Foundations" is a conversation with Claude about the course and about the AI Fluency Framework, whose four competencies (the 4Ds) are Delegation, Description, Discernment, and Diligence. The conversation also counts as the reflection for the concluding lesson, which sets no separate reflection task.

1. Get a copy of the AI Fluency Framework from https://ringling.libguides.com/ai/framework.
2. Upload that copy to Claude.
3. Open a discussion. The course suggests four directions:
   - **Application.** Tell Claude that you have completed a course covering the four competencies, and discuss how they might apply to your degree program, your job, or another setting.
   - **The future.** Explore how the framework might evolve as AI capabilities advance, and which new competencies might become important. The course asks learners who try this one to reach out and report what they discover.
   - **Self-assessment.** Ask Claude to help identify, from the conversation itself, which of the 4Ds you seem to understand well and which you may need to develop further.
   - **Review of past work.** Share an exercise you did during the course and analyze it with Claude to improve your competencies.
4. Keep practicing after the conversation ends.

The last step follows from how the course says fluency develops: through intentional practice of the four competencies, not through overnight mastery. Every interaction with AI, this one included, is an opportunity to refine the skills and deepen understanding.